Who runs the Amazon S3 setup when a platform's customer holds the bucket for Enterprise Frontier Safeguards (EFS)? The customer does. Which file they run matters just as much, because review-only copies of the CloudFormation template and Terraform file also appear in Anthropic's documentation and must not be deployed. The customer should run a single file, the one provided in the **Connect storage** dialog box at its Create in AWS step.